**I'm writing a parser for the result of adding a service account to a workspace in the Claude API. What shape comes back?**

A successful `POST /v1/organizations/service_accounts/{service_account_id}/workspaces` (Add Workspace To Service Account) returns a `ServiceAccountWorkspaceMember` object. Its `type` is `"service_account_workspace_member"`, and it has five other fields: `created_by_actor_id` (string or null), `implicit` (boolean or null), `service_account_id` (a tagged ID of the form `svac_...`), `workspace_id` (a tagged ID of the form `wrkspc_...`) and `workspace_role`. This sample 200 response uses placeholder values:

```json
{
  "created_by_actor_id": "created_by_actor_id",
  "implicit": true,
  "service_account_id": "service_account_id",
  "type": "service_account_workspace_member",
  "workspace_id": "workspace_id",
  "workspace_role": "workspace_admin"
}
```

Make sure your parser handles null in the two nullable fields.